TRY employees created numerous specialized internal AI agents with Claude Enterprise for creative, strategic and operational functions, according to Anthropic's case study of the Norwegian communications group. Kaare Øystein Trædal, CCO at TRY, described the result: "So many agents have been created across the company that we need to group them or implement a naming convention so people can orient themselves towards the right ones."